**Predictable scope challenges from MCP servers**

Frequent user interaction can be the cost of misconfigured scopes on a Model Context Protocol (MCP) server. For that reason, the 2026-07-28 authorization specification for HTTP-based transports recommends (SHOULD) weighing user experience when deciding what goes into an `insufficient_scope` response, the 403 reply to a token lacking needed permissions. Clients also need behavior they can predict, which leads to the companion recommendation: servers should keep a consistent scope inclusion strategy.